**`.zip` and `.plugin` archives**

`.zip` and `.plugin` are the two file name endings allowed for an archive uploaded as a plugin or version through the Claude Enterprise Plugins API. Either way the file is a ZIP. It may wrap its contents in one top-level folder, must use DEFLATE or STORE compression, and cannot be encrypted or hold symbolic links. A set of individual files is the alternative to a single archive. No file inside the upload may end in `.zip`, while packaged MCP servers (`.mcpb`, `.dxt`) are permitted.